Claude Opus 5.5 can choose the analytical approach for a financial plan on its own. A user who does not know which method to ask for describes their situation and says what they want to understand, and the model identifies an approach from that context. A sample prompt states the person's age, target retirement age, account types and balances, both partners' incomes, monthly spending and mortgage payoff date, and closes with the question "Where does this plan break and what are the highest-leverage moves?"